Model mismatch and prefix mismatch are two ways a resent thinking block can be unusable under Claude's preserved thinking feature, and their outcomes differ. In a model mismatch, the new model can't use the block, as when Claude Opus 5.5 receives Claude Fable 5.1's reasoning; the Claude API drops it for that request and never raises an error over it. In a prefix mismatch, the `system`, `tools` or earlier messages changed, the block fails the prefix check, and the request can get a 400 error.